**Q: Our paralegal team figured that once `docket-watcher` computes a deadline, we can push it straight onto the calendar. That's the point of the agent, right?**

No. The README for the `docket-watcher` template in Anthropic's anthropics/claude-for-legal repository states that "Computed deadlines are leads, not calendar entries." The agent's role ends at recommending a date. Before that date is docketed, a licensed attorney must verify it against the controlling local rule, standing order and case management order. The stated reason is that missing a court deadline has malpractice consequences.

The README describes the agent as upstream of the docketing decision and not a substitute for it. In its division of labor, the agent surfaces and recommends a deadline, and the docketing attorney confirms it against the controlling rule and books the date.